**Q: Am I right that JAKALA's "AI Factory" is a way of delivering client work rather than a single piece of software? And where does Claude come in?**

Yes. The AI Factory is the flagship offering of JAKALA, a Milan-based data and AI company, and it is an integrated delivery model. It brings together three things in one governed engagement: proprietary data infrastructure, in-house AI products, and production agents. Anthropic's case study describes Claude as the reasoning engine of this model. Claude appears in two places: on 3,000+ employee seats inside JAKALA, and within the production agents that JAKALA deploys into its clients' environments.